An intern at a travel-postcard startup copies a Python streaming example from the Claude documentation, and it looks for an API key. The startup has none, since it reaches Claude through Claude Models on Google Cloud (Anthropic managed), which doesn't use API keys.

Samples across the documentation create the Claude API client and read a key. Making one run on the Google Cloud offering means replacing two lines, the import and the client constructor:

```python
from anthropic import AnthropicGoogleCloud

client = AnthropicGoogleCloud()
```

This client, which is in beta, installs with `pip install -U "anthropic[google_cloud]"`. It resolves Google credentials and builds the base URL from the project, location and workspace ID. The intern sets `ANTHROPIC_GOOGLE_CLOUD_PROJECT` and `ANTHROPIC_GOOGLE_CLOUD_WORKSPACE_ID` first. Request bodies and streaming match the Claude API.